**Will enabling async tools make my Managed Agents sessions pricier? My plan was to watch spend for a bit and put a cap on a session if it gets out of hand.**

It can cost more, and that plan has a gap. Async tools, the Claude Managed Agents feature (beta, header `managed-agents-2026-04-01`) that keeps an agent working while its tool calls run, can add both runtime and token costs to a session.

The way to limit that is a session budget, but a budget can't be attached to a session later. Include it in the same creation request where you set `async_tools` to `{"type": "enabled"}`. A session that was created without a budget stays without one, so decide on the cap before you make the request.